Every night, an unattended job written by Oluwaseun resends the full desired settings for each bot identity. One bot is already an administrator, so the job sends `"organization_role": "admin"` again, and he assumes that a value which changes nothing is harmless.

The Claude API's Update Service Account endpoint, `POST /v1/organizations/service_accounts/{service_account_id}`, has a condition here. Setting `organization_role` to `admin` may require an interactive credential, even when the role is unchanged. An interactive credential is a user OAuth token or a Console session.

Since his job only needs to refresh descriptions, Oluwaseun drops the role from the body, and an omitted `organization_role` stays as it is:

```json
{"description": "Nightly sync bot"}
```

When a service account really needs promotion to `admin`, he uses a user OAuth token with the `org:admin` scope.